A homework-help app on Claude Sonnet 5 resends the same long curriculum prompt with every question, so cached input is a big part of its traffic. The team wants a newer model without redoing its token counts, and part of the app runs with reasoning switched off.

Claude Sonnet 5.5 succeeds Claude Sonnet 5 at the same $2 input and $10 output per million tokens, except that cache reads cost $0.10. It uses the same tokenizer as Claude Sonnet 5, so existing counts stay valid, and it has 1M context and 128K max output. It is the previous Sonnet and is still served.

Adaptive thinking is on by default, and effort defaults to `high`. The effort levels are recalibrated on Claude Sonnet 5.5, so earlier settings deserve a retest. Thinking can still be turned off with `{type: "between_tools"}` at effort `high` or below.